For archiving one of a tunnel's certificates, the Claude API's beta organization reference shows a POST request to a path that names the tunnel, then the certificate, and finishes with `archive`.

```
POST /v1/organizations/tunnels/{tunnel_id}/certificates/{certificate_id}/archive
```

Like the create, list and get calls beside it under MCP tunnels, it bears the "Deprecated" label. The operation is named Archive Tunnel Certificate.